**Q: Our staging and production apps live in separate Claude Workspaces. Could production read the results of a batch that staging created? And can one request in a batch see another's content?**

No on both counts. A Message Batch and its results are isolated within the Workspace where the batch was created. Only API requests in that same Workspace can access them, along with users who have permission to view Workspace batches in the Console. If production needs the results through the API, create the batch in the production Workspace.

Inside a batch, the Message Batches API processes each request independently, with no data leakage between requests.